**My support bot loses the user's last two messages every time the context gets summarized. Any hook for that?**

Turn on `pause_after_compaction`. Threshold compaction, a beta feature of the Claude Messages API (header `compact-2026-01-12`), summarizes older context once input tokens reach a trigger. The boolean `pause_after_compaction` defaults to `false`, so the API normally writes the summary and goes straight on to the reply. With `true`, it stops after generating the summary:

```python
context_management={
    "edits": [{"type": "compact_20260112", "pause_after_compaction": True}]
}
```

During that stop, your code can add content blocks, such as the recent messages you want preserved or specific instruction-oriented messages, and then send the next request. The pause also happens when no summary is written, so keep the original messages if the `compaction` block's content is empty.